**`allowedEnvVars` in Claude Code HTTP hooks**

The `allowedEnvVars` array lists the environment variables that a Claude Code HTTP hook (`type: "http"`, which POSTs event data to an endpoint) may resolve in its header values. Headers can refer to a variable as `$VAR_NAME` or `${VAR_NAME}`. Only names in the array are filled in, and every other `$VAR` reference remains empty. These fields from a hook definition let `MY_TOKEN` resolve:

```json
{
  "type": "http",
  "url": "https://hooks.example.com/tool-use",
  "headers": { "Authorization": "Bearer $MY_TOKEN" },
  "allowedEnvVars": ["MY_TOKEN"]
}
```